# Handover note: taking over our Claude directory connector

You now own our listing in the Claude connector directory, where our remote MCP server is published. The dashboard is in the developer portal at claude.ai/directory/manage, and it uses the same access as submitting a connector. These are the points that confused me at first.

**Reporting usage.** Each month someone adds up the rows of the Usage by product table, which splits calls by Claude product such as claude.ai and Claude Code, and asks why the result differs from the 30-day **Tool calls** total. The two numbers aren't meant to reconcile. The per-product view spans only 7 days, omits products with fewer than 50 calls, is limited to a fixed list of Claude surfaces, and filters out the traffic from Anthropic's internal monitoring. Quote the 30-day card when asked for a total. Mention too that the metrics are in beta, update daily, and can be up to 24 hours behind. They count only traffic from Claude, so our server logs may show activity from other MCP clients that the portal doesn't.

**Moving file storage.** Our connector uploads and downloads files through specific hosts. When the infrastructure team adds a storage host or retires one, open the connector in the portal, switch to the **Settings** tab, and use **File hosts** to add or remove it. Hosts need Anthropic's approval, so include that request in any migration plan.

**When the portal has no control for it.** The submission detail page handles listing metadata, company details, the display name, and authentication. For a listing edit that the dashboard can't make, or for anything that must be escalated, write to `mcp-review@anthropic.com`.